While rewriting her department's troubleshooting wiki, a technical writer collects screenshots of Claude Code certificate failures, and they don't match each other. One begins `Unable to connect to API: Self-signed certificate detected`. Another stops at `Check your proxy or corporate SSL certificates` and names no error code.

The differences come from the Claude Code version. Before v2.1.361, the `SELF_SIGNED_CERT_IN_CHAIN` message began with `Unable to connect to API: Self-signed certificate detected`; from that version on it starts with `Unable to connect to API: SSL certificate verification failed (SELF_SIGNED_CERT_IN_CHAIN)`. Before v2.1.273, both the `UNABLE_TO_GET_ISSUER_CERT_LOCALLY` and `SELF_SIGNED_CERT_IN_CHAIN` messages ended at `Check your proxy or corporate SSL certificates`, without the OpenSSL code or the `NODE_EXTRA_CA_CERTS` hint.

She can file all of them under one wiki entry for a TLS certificate that Claude Code couldn't verify, labelling each screenshot by version.